**Matching folders, depths, and alternatives in an approval rule**

To cover everything in a folder named `infra`, a Claude Approvals rule in `.claude/approvals.yml` needs the pattern `infra/**`. Two shorter spellings fail: `infra/` is refused, and `infra` alone matches nothing inside the folder. Crossing any number of folders, even dot folders, takes `**`, which must stand as a full path segment. Staying inside a single folder takes `*`. A choice between alternatives is written `{a,b}`, a single character from a set is `[ab]`, and a single arbitrary character is `?`. All of these belong under the rule's `paths` key.

```yaml
    paths: ["{infra,deploy}/**"]
```